**Q: My agent needs to open files and change them. Does the Claude API have something ready-made, or do I design my own file tool?**

Anthropic provides a text editor tool for cases where Claude needs to read or edit files. Through it, Claude can view files, create new ones and edit existing ones.

The tool is client-side. Anthropic has already defined its name, its schema and the way Claude uses it, so you skip the design work. The file operations themselves run through your implementation: Claude requests a view, a creation or an edit, and your code performs it. A reference implementation is provided for the text editor tool, which gives you something to work from when you write that part.